Priya leads backend engineering at a logistics company and wants Claude to look over every change her team proposes on GitHub. She assumed she would have to wire something into each project herself, and she wasn't sure how Claude would get into the repositories at all.

The feature she wants is Code Review, in which Claude reviews GitHub pull requests and comments inline on the affected lines. It is available to organizations on a Team or Enterprise plan. A review reaches a repository through the Claude GitHub App, and that app is installed during setup by an Owner or a Claude Ship admin of the Claude organization. Priya holds neither role, so she asks her organization's Owner to run the setup, which covers installing the app and choosing repositories, a review level, and when reviews run.